**Two preparations before cURL can sign a Claude request to Bedrock**

Check your cURL version and load your credentials before calling Claude on Amazon Bedrock's `bedrock-runtime` endpoint by hand. The version matters when the model ID includes a colon, as `anthropic.claude-haiku-4-5-20251001-v1:0` (Claude Haiku 4.5) does: use 8.9.0 or newer, which signs such a path correctly. Credentials come from the AWS CLI:

```bash
eval "$(aws configure export-credentials --format env)"
```

Then add three options to the `curl` command:

```bash
--aws-sigv4 "aws:amz:us-west-2:bedrock" \
-u "$AWS_ACCESS_KEY_ID:$AWS_SECRET_ACCESS_KEY" \
-H "x-amz-security-token: $AWS_SESSION_TOKEN"
```

The second and third hand over the credentials, and the signing option is `--aws-sigv4`.